**MCP prompt arguments are untyped strings**

Prompt arguments in the Model Context Protocol (MCP) are the inputs to a prompt, the reusable template that a server offers. They have no types, and every value is sent as a string, including dates and amounts. Server authors should therefore state the expected format in each argument's `description`, as this date argument does:

```json
{
  "name": "departureDate",
  "description": "First day of the trip, as YYYY-MM-DD",
  "required": true
}
```